**Walkthrough: answering two weather calls from one Claude response in Java**

Suppose a request sent with the Anthropic Java SDK's `client.beta().messages().create(...)` uses `Model.CLAUDE_OPUS_5_6`, offers a `GetWeather` tool class, and asks to compare Dallas with New York. Suppose too that the returned `BetaMessage` contains two `tool_use` blocks, which are Claude's requests to run a tool. Both have the same tool name, so each answer needs something else to identify its call.

That something is the block's ID. This pipeline handles every call in the response:

```java
List<BetaContentBlockParam> toolResults = response.content().stream()
    .flatMap(contentBlock -> contentBlock.toolUse().stream())
    .map(toolUseBlock -> BetaContentBlockParam.ofToolResult(BetaToolResultBlockParam.builder()
        .toolUseId(toolUseBlock.id())
        .contentAsJson(callTool(toolUseBlock))
        .build()))
    .toList();
```

The `flatMap` step keeps only the tool calls. For each one, `.toolUseId(toolUseBlock.id())` links the result to the call that asked for it, so the Dallas temperature cannot be confused with New York's. `BetaContentBlockParam.ofToolResult(...)` then wraps the built result as a content block.

The name serves a different purpose: it selects the code to run. `toolUseBlock.name()` returns `get_weather` here, the snake-case form of the class's simple name.

```java
private static Object callTool(BetaToolUseBlock toolUseBlock) {
    if (!"get_weather".equals(toolUseBlock.name())) {
        throw new IllegalArgumentException("Unknown tool: " + toolUseBlock.name());
    }
    GetWeather tool = toolUseBlock.input(GetWeather.class);
    return tool != null ? tool.execute() : new Weather("unknown");
}
```

`execute()` and `Weather` belong to the application. With the two-element list ready, the conversation is extended in a fixed order:

```java
createParamsBuilder.addMessage(response).addUserMessageOfContentBlockParams(toolResults);
```

`addMessage(response)` appends Claude's reply exactly as received, thinking blocks included if there are any. The next call appends one user message carrying both `tool_result` blocks, one per `tool_use` block.